**A brand-new workspace has no limits configured. Is it unlimited?**

*Created a workspace on Claude Platform yesterday and never touched its spend or rate limits. Does that mean it can run without any ceiling?*

It still has a ceiling. When a workspace has no limits set, its limits match your organization's. Leaving the fields empty gives it the same allowance as the organization, and nothing beyond that.

Custom workspace limits work in one direction only. A workspace spend limit or rate limit can hold that workspace below the organization's limits, but it can never raise them. Set one when you want the new workspace restricted more tightly than the organization as a whole. If you don't need that, leave it unset and the organization's values apply.